# Worked example: reading an `updates` array from the Compliance API

Suppose that a call to `GET /v1/compliance/activities` returns a `ClaudeOrganizationSettingsUpdated` activity, the Compliance API's record of organization setting changes, and that its `updates` field looks like this:

```json
[
  {"type": "claude_code_fast_mode_enabled", "previous_value": false, "current_value": true},
  {"type": "claude_ai_skill_creation_enabled", "previous_value": true, "current_value": false},
  {"type": "cowork_trusted_devices_required", "previous_value": null, "current_value": true},
  {"type": "frontier_services_data_use_enabled", "previous_value": true, "current_value": false}
]
```

The first object concerns the Claude Code fast mode setting, which moved from false to true. Two other Claude Code features use the same boolean-or-null shape under their own names: routines as `"claude_code_routines_enabled"` and Workflows as `"claude_code_workflows_enabled"`. Neither appears here, so this activity records no change to them.

In the second object, the Claude.ai skill creation setting went from true to false. Its two value fields are optional, and each holds a boolean or null.

Cowork is the subject of the third object. The trusted devices enforcement setting for Cowork now reads true, and its earlier value is null, which the field permits and which a reader should report as null instead of false. This object says nothing about Claude Code, whose trusted devices setting is tracked separately as `"claude_code_trusted_devices_required"` with the same boolean-or-null values.

The last object shows the frontier services data use setting changing from true to false. As with skill creation, `previous_value` and `current_value` for `"frontier_services_data_use_enabled"` are optional booleans or null.